"One workspace + environment per trust boundary" is the isolation rule for untrusted code in Claude Managed Agents self-hosted sandboxes. Each group of workloads that must be kept apart from the others gets a workspace of its own and a self-hosted environment of its own. An environment key, `ANTHROPIC_ENVIRONMENT_KEY`, is scoped to one environment's work queue, so separate environments also mean separate keys. Setting up this division is the customer's responsibility, and Anthropic cannot sandbox tool execution inside the customer's container.